An agency builds marketing copy tools and keeps dozens of Claude workspaces. Pointing each one at the agency's Amazon S3 bucket by hand is slow, so a developer wants a loop.

The Admin API can attach a customer-owned storage bucket for Enterprise Frontier Safeguards (EFS, in beta), so that a workspace's Sealed Safety Data goes there. Once the bucket is activated, send `POST /v1/organizations/workspaces/{workspace_id}` with `inference_data_privacy.safeguards_storage` set to type `external` and the bucket's ID. The Claude Console calls this field **Sealed Safety Data storage**. In Python:

```python
client = anthropic.Anthropic()

workspace = client.beta.organization.workspaces.update(
    "wrkspc_01JwQvzr7rXLA5AGx3HKfFUJ",
    inference_data_privacy={
        "safeguards_storage": {
            "type": "external",
            "external_storage_id": "estrg_01SDCCSbTxrXDpWc1phhtcfK",
        },
        "human_review": {"type": "disabled"},
    },
    betas=["efs-2026-10-01"],
)
```

The `human_review` entry is there because EFS needs Anthropic Human Review off. After a successful request, the bucket's status is `active`. Repeat the call for each workspace ID.